A life sciences team planning AI governance around FDA oversight has six matters to consider. Pre-market submission requirements, clinical validation and labeling are three of them. The other three are post-market surveillance, adverse-event reporting, and the management of modifications under a predetermined change control plan. This list of key considerations appears in Anthropic's Enterprise AI Transformation Guide for Life Sciences.